A finance director at a large retailer is asked to approve handing part of a big advertising budget to an automated system. He wants to know whether it saves labor, whether returns improve, and how soon it matches his human buyers.

Anthropic's guide "Building effective AI agents" reports results on all three for Advolve, whose Claude-powered system runs digital customer acquisition across ad platforms. Operational work time fell by 90%. Customer return on ad spend, abbreviated ROAS, rose by 15%. The platform also reached "human-level ROAS when managing multi-million dollar budgets in under 30 days."

That last result carries a condition the director should keep in view: the guide reports it for major enterprise clients managing ad budgets exceeding $100M. He can compare his own budget with that scale before relying on the under-30-days figure.